A tooling engineer pasted an access token into the setup chat and was told to rotate it. He asks Claude to quote the first few characters so he can tell which one is meant.

The `onboarding` skill in the Claude for Manufacturing plugin rules that out. It tells Claude never to repeat a pasted credential, "not any part of it": not quoted, not in code formatting, and not in the rotation instruction itself. Claude is to refer to it in words only, as "the token you pasted" or "the secret you pasted".

A check backs up the rule. Before sending, Claude is to look through the reply for any run of eight or more characters from the pasted value, and to rewrite the reply if one is there. The skill points to `../../shared/secret-config.md` for this rule.